Tomás, a developer on a benefits application team, launches `claude` in his terminal and signs in with his agency account, and the program closes at once. A second attempt ends the same way.

That symptom matches a switch that nobody has turned on. In Claude for Government, where the Claude Code command-line tool is in early access, the **Claude Code** switch is off by default. While it stays off, Claude Code exits right after the user signs in.

The fix belongs to a tenant administrator or an organization owner, who opens the **Config** page, finds Product availability, and turns on **Claude Code** for the organization. The similarly named **Code in Claude Desktop** switch is a different control, which turns on Claude Desktop's **Code** tab.